Gareth writes firmware and needs Claude Code to check his driver against a 90-page chip datasheet in PDF form. He has been splitting the document into small files with a separate utility because he assumes a long PDF is too much to hand over.

The splitting isn't needed, because the Read tool in Claude Code handles page ranges. Claude reads short `.pdf` files whole. Once a PDF runs longer than 10 pages, Claude reads it in ranges by passing a `pages` parameter, with a value such as `"1-5"`, and can take up to 20 pages at a time. Gareth can leave the datasheet intact and say, "Read pages 41 to 55 of the datasheet and compare the register table with my header file." Covering all 90 pages takes several reads.